The Zoom Phone skill is part of the Zoom plugin, a partner-built Claude plugin kept in the GitHub repository anthropics/knowledge-work-plugins for planning, building, and debugging Zoom integrations. Its material was drawn from a crawl of Zoom's developer documentation at `https://developers.zoom.us/docs/phone/`. The skill's source map records the crawl configuration as depth `10` and concurrency `10`, with Android excluded.